Suppose a team on Amazon Bedrock (bedrock-runtime) wants Claude Sonnet 4.6 to work a desktop. That model is supported in beta, as are Claude Haiku 4.5, Opus 4.5, Opus 4.6, and Opus 4.7. To leave beta, the team can switch to Haiku 5.5; Sonnet 5, 5.5, or 5.6; Opus 4.8, 5, 5.5, or 5.6; Fable 5, 5.1, or 5.2; or Mythos 5.1 or 5.2. Those thirteen models have available status for the computer use tool on bedrock-runtime through the Messages API.